The Scapegoat plugin for Claude uses four hooks, each of which runs at a particular moment. `PreToolUse` runs before a tool call, and `SessionStart` runs when a session starts. `Stop` runs when Claude finishes responding, while `SubagentStart` runs when a subagent starts. All four appear among the contents of the plugin's listing in the Claude marketplace.